The metadata server's `identity` endpoint returns the Google-signed token that a Google Cloud workload uses for Workload Identity Federation with the Claude API. Decoding it from inside the workload verifies the setup. The `curl` call fetches the token and `jq` decodes its payload:

```bash
curl -sS -H "Metadata-Flavor: Google" \
  "http://metadata.google.internal/computeMetadata/v1/instance/service-accounts/default/identity?audience=https://api.anthropic.com&format=full" \
 | jq -rR 'split(".")[1] | gsub("-";"+") | gsub("_";"/") | @base64d | fromjson'
```

Confirm that `iss` is `https://accounts.google.com`, `aud` is `https://api.anthropic.com`, and `email` matches the value in the federation rule.